# Design note: an internal tool for editing Claude Tag Bundle Domains

**Scope.** The tool wraps one beta Claude API call, `POST /v1/organizations/claude_tag/bundles/{bundle_id}/domains/{domain_id}` (Update Bundle Domain). Its target is a Bundle Domain, the network rule by which a Claude Tag Bundle allows or blocks requests in the sessions that can use it.

**Input checks.** The two path identifiers are easy to swap, so the tool checks prefixes: `capp_` for `bundle_id` and `apr_` for `domain_id`. An update does not change the rule's identifier, so a stored `domain_id` remains usable.

**Building the body.** The tool sends only the fields that the operator edited, since anything left out is unchanged, including fields within `match`. When the operator changes `action`, the tool adds `ports`, `methods`, and `path_patterns`, which the endpoint requires in that case. List fields are always sent complete, so adding one host means sending the existing hosts plus the new one.

**Error reporting.** The tool reads `error.details.error_code` from the response body and shows it next to the HTTP status. It recognizes these codes:

| Status | Codes |
|---|---|
| 400 | `bundle_attachment_not_supported`, `bundle_on_call`, `cmek_not_ruled_out`, `cmek_operation_unsupported`, `credential_host_restricted`, `domain_limit_exceeded`, `domain_read_only` |
| 403 | `api_key_scope_missing`, `claude_tag_writes_not_enabled`, `compliance_configuration_restricted`, `organization_level_scoped_api_key_required`, `remote_sessions_not_enabled` |
| 409 | `domain_already_exists`, `slack_channel_set_up_settings_conflict` |

The endpoint can also return the API's general HTTP errors, so the tool keeps a fallback branch that displays the status and raw body for any failure outside this table.